Late on a Friday, Marcus, an engineer at an events company, gets a message from his manager: "Turn on that video option for the new organizer." He opens the repository of their Zoom Video SDK app and starts looking for a flag to flip.

He may be searching in the wrong place. The Video SDK licensing reference in the Zoom Plugin for Claude, from Anthropic's knowledge-work-plugins repository, covers requests phrased as "assign license" or "enable feature". It says the answer is typically two confirmations: check the account/admin configuration in the Zoom portal or Marketplace, and check that the SDK credentials are from the correct account. The reference adds, "This is often not a code change, it's configuration." Marcus therefore asks the account admin to review the settings in the Zoom portal or Marketplace, and he verifies which account issued the credentials his app uses.